Midway through a support chat, an agent needs the tools of a ticketing system exposed through an MCP connector server. The `tools` array can stay as first sent. Details for connecting to the server belong in `mcp_servers`, and an appended `role: "system"` message introduces the tools through a `tool_addition` block. Two betas are required, `inline-tools-2026-09-15` and `mcp-client-2026-09-15`, the latter on the Claude API or Claude Models on Google Cloud (Anthropic managed). What goes in the block's `definition` is an `mcp_toolset`.